The directory `shared/preserved-thinking-migration/` holds two helper scripts for the Claude API's preserved-thinking migration workflow: `prefix_diff.py` and `drop_block_probe.py`. They help audit a harness on models such as Claude Fable 5.2, where a replayed `thinking` block stays valid only if the conversation before it is unchanged. Both are Python 3 with no dependencies. Credentials are needed only for the live modes of `drop_block_probe.py`, and neither script prints them. Launch them from the project directory, since relative paths to captured requests resolve against it.